Daniel, a security lead at a large firm, dislikes taking vendor promises on faith. Anthropic has told him that people rarely look at retained Claude data, and he wants records he can check himself.

Access Transparency is the feature for this. Every time a human at Anthropic reads retained Claude customer data, the read is logged to a tamper-proof entry, and customers with Access Transparency can retrieve those entries. Human review applies only to content flagged by Anthropic's automated safety system, so the log lets Daniel verify that review against a record of actual reads.

The logging covers every human read, but retrieval is for customers who have Access Transparency. Daniel's first step is to confirm that his firm has it, and then he can pull the entries when he audits the firm's use of Claude.